Sam, a product counsel, has two questions on the same afternoon. He wants to know how well built a community skill is before committing to it, and whether other skills exist that fit the work he has just finished.

The Legal Builder Hub plugin in Anthropic's `claude-for-legal` repository has a command for each:

```
/legal-builder-hub:skills-qa [skill]
/legal-builder-hub:related-skills-surfacer
```

`skills-qa` evaluates a skill against the Legal Skill Design Framework before installation. It covers design, failure modes and trust surface, and it includes a prompt-injection heuristic scan, which is not a security audit even when it comes back clean.

`related-skills-surfacer` suggests related community skills based on what Sam has been doing. He can invoke it directly, or it can run via a hook after a task.